Priya manages operations for a small logistics firm whose staff already work with @claude. She wants the agent linked to the tool where Claude drafts documents, and she wonders whether doing so means taking on a whole bundle of other integrations that nobody on her team uses.

The piece she needs is the claude-docs plugin, kept in Anthropic's GitHub repository anthropics/claude-tag-plugins. Its job is to connect Claude to Claude Docs. The repository holds plugins for @claude that link the agent to common SaaS services, and each service is packaged as its own plugin, so a workspace can connect exactly the services it uses. Priya can therefore pick claude-docs alone and leave out plugins such as asana, datadog or hubspot.

For an introduction to Claude Docs itself, the plugin's README points to the support article at https://support.claude.com/en/articles/16923645-get-started-with-claude-docs.